**Q: I'm new to using AI in sales development. If someone at Anthropic had to pick one top piece of advice for a team starting with Claude, what would it be?**

John Albert, a business development rep at Anthropic, named his own in an August 7, 2026 article on how his team uses Claude: "My best advice? Just start experimenting." His reasoning is that the more context and tools a team gives Claude, the more the team can get done. On his team, that context includes a sales knowledge base and outbound guidance, and the tools Claude connects to include Salesforce, Gong, Apollo and Common Room.